**Q: What problem was Grafana Assistant built to solve?**

It targets an expertise barrier. Anthropic's case study on Grafana Labs explains that observability means processing millions of data points every day, all of which need analysis and understanding. Traditional approaches required deep technical expertise for three things in particular: writing queries, creating dashboards and navigating complex workflows. As a result, valuable insights were often locked away from the teams that needed them most. Grafana Assistant, the company's Claude-powered multi-agent assistant, lets people of any experience level reach that data through natural language conversation.